`created_at`, `updated_at` and `archived_at` are the timestamp fields of a `BetaEnvironment`, the environment object that the beta Claude API returns from `POST /v1/environments`. All three use RFC 3339 format. They record when the environment was created, last updated and archived, in that order. Unlike the first two, `archived_at` can be null, which is its value for an environment that has not been archived.

```json
{
  "archived_at": null,
  "created_at": "2026-03-15T10:00:00Z",
  "updated_at": "2026-03-15T10:00:00Z"
}
```